Setting up a fresh machine for a publishing team, an IT administrator needs to know which tools must be present before Claude can follow instructions for reading, creating and converting Word files. The example DOCX skill, a set of custom instructions reproduced in Anthropic's article "How to create Skills" (November 19, 2025), lists five required dependencies and says to install them if they are not available:

```bash
sudo apt-get install pandoc
npm install -g docx
sudo apt-get install libreoffice
sudo apt-get install poppler-utils
pip install defusedxml
```

Each has its own job. Pandoc handles text extraction, and docx is for creating new documents. LibreOffice performs the conversion to PDF. Poppler, installed as `poppler-utils`, supplies `pdftoppm` for converting PDF to images. The last one, defusedxml, is for secure XML parsing.